# Worked Example: A Dockerfile for a Zoom Meeting SDK Linux Bot

The partner-built Zoom plugin in anthropics/knowledge-work-plugins packages a Meeting SDK Linux bot with a multi-stage Docker build, in which one stage compiles the program and a second stage holds what runs. Both stages start from `ubuntu:22.04`.

```dockerfile
FROM ubuntu:22.04 AS builder

# Install dependencies (stable)
RUN apt-get update && apt-get install -y \
    build-essential cmake \
    libx11-xcb1 libxcb-xfixes0 libxcb-shape0 \
    libglib2.0-dev libcurl4-openssl-dev

# Copy SDK (any version)
COPY zoom-meeting-sdk-linux_*.tar.gz /tmp/
RUN cd /tmp && tar xzf zoom-meeting-sdk-linux_*.tar.gz

# Build app
COPY . /app
WORKDIR /app
RUN cmake -B build && cd build && make

# Runtime stage
FROM ubuntu:22.04
COPY --from=builder /app/build/meetingBot /usr/local/bin/
COPY --from=builder /tmp/lib*.so /usr/local/lib/

# PulseAudio setup (required for raw audio)
RUN apt-get update && apt-get install -y pulseaudio && \
    mkdir -p ~/.config && \
    echo "[General]\nsystem.audio.type=default" > ~/.config/zoomus.conf

CMD ["meetingBot"]
```

**The builder stage** installs seven packages: `build-essential`, `cmake`, `libx11-xcb1`, `libxcb-xfixes0`, `libxcb-shape0`, `libglib2.0-dev` and `libcurl4-openssl-dev`. The wildcard in `zoom-meeting-sdk-linux_*.tar.gz` lets it unpack any SDK version, so the file name needs no edit after an upgrade. Compilation is the single line `cmake -B build && cd build && make`.

**The runtime stage** takes two things from the builder. The compiled bot, `meetingBot`, goes to `/usr/local/bin/`, and the SDK's shared libraries matching `lib*.so` go to `/usr/local/lib/`.

**The audio setup** comes last. According to the plugin's Meeting SDK Linux guide, raw audio requires PulseAudio to be set up in Docker or headless environments. The Dockerfile therefore installs the `pulseaudio` package, creates the `~/.config` directory, and writes `~/.config/zoomus.conf`. That file holds a `[General]` heading followed by the setting `system.audio.type=default`. The container then starts the bot through `CMD ["meetingBot"]`.